**Authentication for `/v1/organizations/analytics/user_usage_report`**

`/v1/organizations/analytics/user_usage_report`, the Claude API's legacy Get Per-User Token Usage endpoint, is called in Anthropic's example request with the API key sent as a bearer token:

```bash
-H "Authorization: Bearer $ANTHROPIC_API_KEY"
```

Two conditions apply. The key must have the `read:analytics` scope, and the organization must be on a Claude Enterprise plan. Because this report is legacy, a new integration should target `GET /v1/organizations/analytics/usage` in the Usage and Cost Analytics API.